**What's the difference between an Analytics API key and an Admin API key when reporting on Claude Code? The names sound interchangeable.**

They are different key types for different APIs. An Admin API key is a credential for the Claude Code Analytics API, the Admin API endpoint at `/v1/organizations/usage_report/claude_code`. Its records cover only usage authenticated against your Claude Console organization.

An Analytics API key goes with the Claude Enterprise Analytics API. In Claude Enterprise organizations, that is the API that reports the Claude Code activity of claude.ai users. If your organization is on Claude Enterprise and you want to see what its claude.ai users do in Claude Code, use the Claude Enterprise Analytics API with an Analytics API key instead of an Admin API key.